**Stamped for merge queue**

**Stamped for merge queue** is the title that Claude Approvals normally puts on the check for a commit created by a GitHub merge queue. Claude Approvals, which adds a check reporting who has to approve a pull request under your repository's policy file, doesn't evaluate these queue commits. It normally marks them as passed. One exception is a pull request last evaluated in observe mode, whose queue commit normally gets a neutral check with a title that starts **(observe mode)**.